**Q: I always thought an agent loses everything when the process ends. How does the Agent SDK Workshop's demo agent remember after a restart?**

Forgetting is not inevitable, and stage 3 of the workshop's guided demo shows how to avoid it. At stage 0 the agent has no state at all. In stage 3, the last one, you turn on `ENABLE_MEMORY` in `config.py`. That switch uses `hooks` from the Claude Agent SDK for Python together with a persistence tool, and the combination lets the agent remember across restarts. Flip the switch and run `./workshop demo` again to see it work. When you want the agent to start fresh, `./workshop reset` clears all memory files.